An executive assistant at a nonprofit spends her mornings copying text from email threads, shared documents and chat channels into an AI tool so it understands what she is asking about. She wants it to have that background already, and to work where she does.

Anthropic's enterprise offering lets organizations connect Claude to Gmail, Google Drive, Slack and more, which gives Claude context from across their stack of tools. With those connections set up, the material she has been pasting can come from the services themselves. Location is the second half of her problem, and Anthropic offers two options there: Claude can be used directly inside Microsoft 365, or with Google Chrome.